**Q: We think our MCP SDK has outgrown its tier. How do we get it bumped up?**

Maintainers of a Model Context Protocol (MCP) SDK request a higher tier in four steps:

1. Self-assess the SDK against the tier requirements.
2. Open an issue in the modelcontextprotocol/modelcontextprotocol GitHub repository and include the supporting evidence.
3. Pass the requested tier's conformance threshold (80% for Tier 2, 100% for Tier 1) on the latest stable release.
4. Obtain approval from the SDK Working Group.

Meeting the numbers doesn't promote an SDK automatically. The SDK Working Group makes the final tier assignment and records the decision and its rationale as its charter sets out.